The status change sub-mode of `/ip-legal:portfolio --update`, in the ip-legal plugin of Anthropic's claude-for-legal repository, handles requests such as "Mark TM-US-004 as abandoned." For that kind of request the skill gives Claude three edits to make in the portfolio register: update the asset's `status`, clear `next_deadlines` (the field that holds the asset's computed upcoming deadlines), and note the date on which the asset was abandoned.